An IT administrator on a Team or Enterprise plan who is preparing a company-wide Mac rollout has to pick between a drag-and-drop `.dmg` and an installer package. For enterprise use, the recommended choice is the installer package. In the case of Claude Desktop for macOS, that means selecting the `.pkg` file, which is also what gets uploaded in an MDM (mobile device management) deployment.